# Design note: a Java service on Claude Platform on AWS

**Scope.** The service calls Claude Platform on AWS through `AwsBackend`, the Java SDK's beta client for that platform.

**Dependencies.** The build needs two artifacts at the same version. In Maven:

```xml
<dependency>
    <groupId>com.anthropic</groupId>
    <artifactId>anthropic-java</artifactId>
    <version>3.27.0</version>
</dependency>
<dependency>
    <groupId>com.anthropic</groupId>
    <artifactId>anthropic-java-aws</artifactId>
    <version>3.27.0</version>
</dependency>
```

Gradle builds use the same coordinates.

**Region.** Java treats the environment differently from the other SDKs. It consults the environment only when the code calls `AwsBackend.fromEnv()`. That call relies on the default AWS Region provider chain, which looks at the AWS config file and EC2 instance metadata as well. The alternative is to set the region explicitly with `.region()`.

The service signs requests with AWS Signature Version 4 (SigV4), so one of these two routes is mandatory. The client uses the region for signing and for building the base URL, assumes none by default, and raises an error when a needed region is missing. A deployment could omit the region only by using an API key with a base URL set in `ANTHROPIC_AWS_BASE_URL`.

**Credentials.** The Java options are `.apiKey()`, `.awsAccessKey()` with `.awsSecretAccessKey()`, and `.awsProfile()`.

**Handing out access.** If the service later supplies credentials to another process, AWS offers the Java library `aws/token-generator-for-aws-external-anthropic-java`, alongside JavaScript and Python versions. It reads AWS credentials through the standard provider chain and produces a time-limited token for the `Authorization: Bearer <token>` header.